**Worked example: a quarterly sales report with reportlab**

The pdf skill in Anthropic's anthropics/skills repository includes an advanced reference, REFERENCE.md, that builds a report with reportlab's platypus layer. The method has three parts: create a document object, gather the content in a list, and build the file. The sales figures below are sample data.

```python
from reportlab.platypus import SimpleDocTemplate, Table, TableStyle, Paragraph
from reportlab.lib.styles import getSampleStyleSheet
from reportlab.lib import colors

data = [
    ['Product', 'Q1', 'Q2', 'Q3', 'Q4'],
    ['Widgets', '120', '135', '142', '158'],
    ['Gadgets', '85', '92', '98', '105']
]

doc = SimpleDocTemplate("report.pdf")
elements = []

styles = getSampleStyleSheet()
title = Paragraph("Quarterly Sales Report", styles['Title'])
elements.append(title)

table = Table(data)
table.setStyle(TableStyle([
    ('BACKGROUND', (0, 0), (-1, 0), colors.grey),
    ('TEXTCOLOR', (0, 0), (-1, 0), colors.whitesmoke),
    ('ALIGN', (0, 0), (-1, -1), 'CENTER'),
    ('FONTNAME', (0, 0), (-1, 0), 'Helvetica-Bold'),
    ('FONTSIZE', (0, 0), (-1, 0), 14),
    ('BOTTOMPADDING', (0, 0), (-1, 0), 12),
    ('BACKGROUND', (0, 1), (-1, -1), colors.beige),
    ('GRID', (0, 0), (-1, -1), 1, colors.black)
]))
elements.append(table)

doc.build(elements)
```

The title is a `Paragraph` in the `'Title'` style from the sample stylesheet, and the table comes from a list of rows. Both are appended to `elements`, which `doc.build(elements)` turns into `report.pdf`.

Every entry passed to `TableStyle` is a tuple holding a command, a start cell, an end cell and the command's values. Three ranges do all the work here. The pair `(0, 0), (-1, 0)` covers the header row, `(0, 1), (-1, -1)` covers the body rows, and `(0, 0), (-1, -1)` covers the whole table.

Reading the tuples by range shows the result. The header gets a grey background, whitesmoke text in Helvetica-Bold at size 14, and bottom padding of 12. The Widgets and Gadgets rows get a beige background. All cells are centered and share a black grid.